**Runbook: token exchanges stop working after a cluster upgrade**

*Applies to:* self-managed Kubernetes clusters that reach the Claude API through Workload Identity Federation (WIF), with a federation issuer in `inline` JWKS mode. A JWKS is the key set that Anthropic uses to validate the signature on the cluster's tokens. In `inline` mode the keys are pasted into the issuer record, and keeping them current is your job.

*Background:* the Anthropic SDK rereads the pod's projected service account token from disk for every exchange and refreshes the Anthropic access token without application code. The cluster's service account signing key rotates rarely, typically only during upgrades, but exchanges fail with a signature error until the issuer holds the new keys.

1. **Read the response.** A denied exchange can come back as `401` with type `authentication_error` and the message `Authentication failed`. That response is opaque and does not carry the reason.
2. **Look up the deny reason.** Open the authentication history page in the Claude Console at `https://platform.claude.com/keys/workload-identity?tab=history`.
3. **Suspect the keys first.** Among Kubernetes-side causes, a JWKS key mismatch is the most common.
4. **Fetch the current keys** from inside the cluster:

   ```bash
   kubectl get --raw /openid/v1/jwks
   ```

5. **Update the issuer.** Supply the contents of the returned `keys` array, without the surrounding `{"keys": [...]}` wrapper.
6. **Confirm recovery.** An exchange that succeeds returns an `access_token` beginning with `sk-ant-oat01-`, together with `expires_in`, which is measured in seconds.

If the history page names a different reason, follow that reason instead of replacing the keys.